A customer support agent for a software company starts each ticket with one guiding model and moves to another when the case gets difficult. It uses the advisor tool in the Claude Messages API (beta header `advisor-tool-2026-03-01`), where an executor model consults an advisor model, and the switch is from `claude-opus-4-8` to `claude-opus-5-6`. The tool definition afterward reads:

```json
{"type": "advisor_20260301", "name": "advisor", "model": "claude-opus-5-6"}
```

Result format depends on the advisor model, so this ticket's history can mix formats. Claude Opus 4.8 returns `advisor_result` with plaintext in `text`, and `claude-opus-5-6` returns `advisor_redacted_result` with `encrypted_content`. The application must handle both, telling them apart by `content.type`, and send each back unchanged. Changing `model` is also an edit to the request's `tools`. When the conversation contains thinking blocks, that edit needs extra care, so the developer should check the multi-turn rules for it before switching.